**Q: I'm an Owner, and our organization has the unified HIPAA configuration applied. Where do I start if I want to open up a domain for one shared Claude Code cloud environment? Do I flip the egress toggle?**

Don't touch that toggle. Leave **Allow network egress** at **Organization settings > Capabilities** as it is, since that control belongs to the procedure for personal environments.

For a shared environment, go to the **Cloud environments** page in admin settings (claude.ai/admin-settings) and open the environment for editing. Under **Network access**, select **Limited**. Two fields then appear, **Allow package managers** and **Allowed domains**, where you choose what sessions can reach. Save the environment afterward, and have developers start a new session in it.